**Getting GPU access for Claude Science on an Apple silicon Mac**

The route to the GPU depends on how the Mac is connected. For SSH, ask Claude how to turn it on. Through remote control, say yes when setup asks about the GPU and about restarting Claude Science, which stops running code, then have Claude test GPU use in the new chat. That route is the fallback when the desktop app doesn't show **Also let code use your GPU**, offered when you turn on **Run directly on this Mac** (switch it off and on again if needed). GPU-enabled code can leave the sandbox and do whatever you can.